One test run of a hotel chain's guest-feedback agent came in 6% cheaper after its developer began shortening the conversation history. Is that a real saving?

Anthropic's measurement of context lifecycle levers on the Claude Platform offers a yardstick: its chart counts any cost change under 10% as no change, and each cost is the mean of three runs. The test ran on Claude Sonnet 5 on August 19, 2026, using a 20-issue triage agent job and a long variant. Requests carried no thinking setting, so thinking stayed at the model's default.

The baseline already had prompt caching and input trimming (image resizing and tool search) turned on. Each comparison added exactly one lever: context editing, compaction, or a prune. By that standard, the hotel developer should enable caching and trimming first, change one lever, average three runs, and read 6% as no change.